**We're a Google Cloud shop. Can we self-host sandboxes for Claude Managed Agents there, or is it Claude API only?**

You can. Self-hosted sandboxes for Managed Agents are offered in beta on three platforms: the Claude API, Claude Platform on AWS, and Claude Models on Google Cloud (Anthropic managed).

Google Cloud comes with an extra job. There you write your own worker, the process that claims work items for your sandboxes, and it calls the Environments Work endpoints.

Authentication differs as well. On a cloud platform the worker uses that platform's credentials instead of the environment service key. On Google Cloud, the worker's IAM role applies to every workspace in the project, so give each untrusted workload a separate project. Separate workspaces in one project don't limit what the worker can reach.